# How Claude Code decides which model runs a session

Claude Code starts a session on the model you have set. When you have set none, it uses the default for your account. The model that actually runs can still differ. In an organization that controls models, admins can block models or set a default that overrides the model you saved. Claude Code can also switch to a fallback model when your model is unavailable or when a safety classifier flags a request. Inside a session, `/status` reports the model you are on, and `/model` changes it.

The `model` setting takes one of two kinds of value. The first is a model alias, a short name that selects a model without an exact version number. The `opus` alias is the recommended starting point for most coding and other complex, multi-step work. `sonnet` suits lighter, well-scoped tasks, `haiku` is the fast and efficient choice for simple tasks, and `fable` is meant for the hardest and longest-running tasks. `best` uses the same model as `opus`. `default`, given to the `--model` flag or the `/model` command, reverts to the runtime default for your account.

The second kind of value is a model name, and its form depends on the provider:

| Provider | What the model name is |
| - | - |
| Anthropic API | A full model name |
| Amazon Bedrock | An inference profile ID or ARN |
| Microsoft Foundry | A deployment name |
| Google Cloud's Agent Platform | A version name |

A separate environment variable, `ANTHROPIC_BASE_URL`, changes where Claude Code sends its requests.